Claude Managed Agents reaches 14 AWS regions on Amazon Bedrock, against 27 for the Messages API. In the Americas, those are N. Virginia, Ohio, Oregon, Canada Central, and São Paulo. In Europe, they are Frankfurt, Stockholm, Ireland, and London. In Asia Pacific, they are Tokyo, Seoul, Mumbai, Singapore, and Sydney. Several Messages API regions are absent, including `us-west-1` (N. California), `eu-west-3` (Paris), and `ap-southeast-4` (Melbourne).